**Browser use tool: three actions, one developer-run browser**

The browser use tool on Claude Platform lets Claude do three things with webpages: navigate them, read them and interact with them. The browser where this happens is one that the developer runs. Its subject is webpages, which sets it apart from the computer use tool, the Messages API tool for controlling desktop computer environments, and from general tool use, which has Claude call external services and APIs.